**Q: Experienced Claude Code user here. With Trusted Devices enabled, I get that my browser and phone enroll. What about the dev machine that actually hosts the Remote Control session? Is there a manual step?**

That machine is handled automatically. The computer running Claude Code receives its own credential when the developer signs in to the CLI.

The enrolled-device and recent sign-in checks apply to viewing or steering a Remote Control session from claude.ai, the Claude mobile apps, or Claude Desktop, where each browser, phone, or desktop app enrolls its own credential. Using Claude Code in the terminal is unaffected by the Trusted Devices setting.